**Slower and pricier after moving to Claude Opus 5**

*Same prompts, new model. Claude Opus 5 keeps rechecking its work and our latency went up. Our template ends with a line asking it to verify the answer. Related?*

Very likely, so delete that line. Claude Opus 5 verifies its work well unprompted, and self-check instructions can push it into over-verification, which adds tokens and latency. The instruction remains useful elsewhere. On other Claude models, appending a sentence like this one catches errors reliably, especially in coding and math:

```text
Before you finish, verify your answer against [test criteria].
```

Replace the bracketed part with your real criteria. If one template serves several models, include the sentence for the others and leave it out for Claude Opus 5.